Newly hired at an event-ticketing company, an engineer inherits several Claude API features and a vague instruction to find out where the money goes. Asking teammates produces only guesses.

A measured profile from the Usage and Cost Analytics API answers four questions directly:

- **Real cache hit rate:** `cache_read_input_tokens` set against uncached input shows how much prompt text is served from the cache.
- **Batch share:** how much traffic already rides the batch tier.
- **Input/output balance:** whether tokens go mostly into prompts or into responses.
- **Concentration:** which models, API keys and workspaces account for the spend.

The organization type matters. A Claude Enterprise organization can't split by service tier, API key or workspace, so the batch-share, per-key and per-workspace answers are unavailable there. The engineer also needs a credential for the API, and its kind depends on organization type and platform.